Set `limits.max_event_read_bytes` higher than the size of your largest session's events if that session holds hundreds of megabytes and you are upgrading self-hosted Claude Managed Agents from 0.16.0 or earlier. Add server memory along with it. A session of that size can otherwise end permanently. For a rough estimate, 10,000 turns take about 140 MB of events.